**Code review question: a teammate wrote our own Python HTTP reader for Claude Managed Agents events and says the timeout argument makes it safe. Approve?**

I'd ask for the SDK methods instead. `sessions.events.stream()` and `sessions.events.list()` are the better choice over hand-rolled HTTP for receiving session events.

The timeout argument also does less than your teammate expects. Both `timeout=(c, r)` in `requests` and `httpx.Timeout(n)` are per-chunk read timeouts, and they reset with every byte received. A connection that trickles data never trips them and can block indefinitely. If the raw-HTTP code has to stay, it needs its own deadline, tracked with `time.monotonic()` at the loop level and ending in an explicit exit.